**Briefing: BYOP mode in the Zoom plugin's cobrowse-sdk skill**

Anthropic's knowledge-work-plugins repository on GitHub includes a partner-built Zoom plugin, kept under `partner-built/zoom-plugin`. Its README describes it as a Claude plugin for planning, building, and debugging Zoom integrations. According to that README, the plugin helps a developer choose the right Zoom surface, shape an implementation, debug failures, and reach the right Zoom references without reading the whole documentation tree first.

One of the plugin's skills is named cobrowse-sdk, and its examples folder holds a short page titled "BYOP Custom PIN", stored at `partner-built/zoom-plugin/skills/cobrowse-sdk/examples/byop-custom-pin.md`. BYOP stands for Bring Your Own PIN. The page defines the mode in a single sentence: "Bring Your Own PIN mode lets you control PIN generation/format in your own application flow."

Two things are therefore under the developer's control in BYOP mode. The first is generation, meaning how the PIN gets produced. The second is format, meaning what shape the PIN takes. Both are handled within the flow of the developer's own application.

The example page is brief and carries no sample code of its own. After the definition, it directs readers to two further references, labelled "Authorization (official)" and "Get Started".